Meera runs a small online tea shop and takes customer payments through Cashfree. She already uses Claude for other work, and she would like to ask about her payments in ordinary sentences in the same place.

The Claude marketplace has a listing for this at claude.com/marketplace/plugins/cashfree. It is the Cashfree connector, which carries the tagline "Your All in One AI Assistant". A connector here is a link between Claude and an outside service, and this one connects Claude with Cashfree. The listing says that users can then manage their "entire payments ecosystem through natural conversation".

To set it up, Meera opens the listing page and selects "Add to Claude", which opens in a new tab. The same page lists the connector's tools by name, among them `get_order`, `create_refund` and `get_next_settlement_date`, so she can see what it covers before adding it.